**Before I file an access request with IT: what permissions do I ask for to pull claude.ai project IDs in bulk?**

That depends on which of three routes you pick. The Export CSV on claude.ai's spend by project or tag page needs only a role that can view spend by project. The Claude Enterprise Analytics API has to be turned on for your organization, and the key needs the `read:analytics` scope. The Compliance API also has to be turned on, with `read:compliance_user_data` on the key. Because that last scope can read every chat, file, and project in the organization, ask for it on a separate key from the one that sets project tags, a beta feature under the header `ce-project-tags-2026-10-09`.